An operations manager has information spread across many tools and teams, and whenever a colleague automates a chore, nobody else benefits from it. Airtree addressed a similar situation with Claude Cowork. Anthropic's guide "The Founder's Playbook: Building an AI-Native Startup" reports that Airtree uses Claude Cowork as the center of its operations infrastructure, bringing together data that had been scattered across a dozen different tools and teams. Sharing is the second change. When one person at Airtree builds a workflow automation with skills, a feature of Claude Cowork, everyone in the organization can use it, including for the to-do list items that never got done.